**Am I right that a Claude Managed Agents session on Amazon Bedrock runs as an IAM role, and that the API response tells me which one?**

Yes on both counts. In the beta Claude Managed Agents API for Amazon Bedrock, the execution identity is an AWS IAM role that a session runs as. Responses use the type `BetaManagedAgentsBedrockExecutionIdentity`, which is a `BetaManagedAgentsAWSRoleExecutionIdentity` object with two fields: `type`, set to `"aws_role"`, and `role_arn`, a string that holds the IAM role's ARN.

```json
{
  "type": "aws_role",
  "role_arn": "<the IAM role's ARN>"
}
```

The request-side counterpart is `BetaManagedAgentsBedrockExecutionIdentityParams`, which is a `BetaManagedAgentsAWSRoleExecutionIdentityParams`.